**We want to freeze an old Managed Agents environment, but a teammate says archiving it will kill the sessions still using it. True?**

Your teammate is mistaken. Archiving a Managed Agents environment (beta) makes it read-only, and existing sessions continue. An environment is what a session points to with its `EnvironmentID`. To archive one with the Anthropic Go SDK:

```go
_, err = client.Beta.Environments.Archive(ctx, environment.ID, anthropic.BetaEnvironmentArchiveParams{})
if err != nil {
    panic(err)
}
```

Pass the environment ID positionally, followed by an empty `anthropic.BetaEnvironmentArchiveParams{}`. Archiving differs from deletion on this point: `client.Beta.Environments.Delete` is allowed only when no sessions reference the environment. For an environment that still has sessions on it, `Archive` is the call that freezes it and lets them carry on.